Two help desk tickets land on the same morning at a university department. A data analyst says Claude no longer builds files for her, and a lecturer says he can't talk to Claude aloud anymore. The technician wonders whether someone changed organization options.

Both questions can be checked in the Claude Compliance API with `GET /v1/compliance/activities`. Setting changes arrive as `ClaudeOrganizationSettingsUpdated` activities, with an `updates` array of typed objects. The type `code_execution_enabled` marks a change to the code execution setting, which lets Claude run code and create files. The type `voice_mode_enabled` marks a change to the setting that allows voice mode, meaning spoken conversations with Claude.

```json
[
  {"type": "code_execution_enabled", "previous_value": true, "current_value": false},
  {"type": "voice_mode_enabled", "previous_value": true, "current_value": false}
]
```

In both types the two values are optional, and each is a boolean or null.